**Q: I upload files from a Ruby worker to Claude in Microsoft Foundry. I figured the SDK streams them from disk, so memory use shouldn't matter. Correct?**

That is not how it works on Foundry. Microsoft Foundry requires a `Content-Length` on the request. Because of that, `Anthropic::FoundryClient`, the Anthropic Ruby SDK's client for Claude in Microsoft Foundry, holds an upload in memory while it is being sent and does not stream it. This applies to file uploads and to skill uploads.

Plan for your worker to have the upload in memory for the duration of the send, and take the size of your files into account when you decide how much memory the process needs.